**The live transcription flow in the Zoom Video SDK for Windows**

Zoom Video SDK live transcription on Windows follows three steps, as laid out by the partner-built Zoom plugin in Anthropic's knowledge-work-plugins repository:

1. Enable transcription by calling `startLiveTranscription()`.
2. Receive captions through the `onLiveTranscriptionMsgInfoReceived()` callback.
3. Display or process the text.

The first step is a call that the application makes, while the second is a callback through which caption data reaches the application.